**"Yes, and use auto mode": alternate labels in Claude Code**

**Yes, and use auto mode** is the option at Claude Code's plan approval prompt that approves a plan and starts in auto mode. Its label depends on the session. When auto mode isn't available to the session, the option reads **Yes, auto-accept edits**. When you started the session with bypass permissions enabled, it reads **Yes, and switch to BYPASS PERMISSIONS (no further prompts) for this session** instead. Read the label before choosing, because approving switches the session to the permission mode that the option describes.